An IT analyst at a health plan is asked to try out an assistant that suggests diagnosis codes from notes. He has two questions: does he need to wire up a separate code lookup service, and can the results feed straight into coverage decisions?

No separate service is needed. The ICD-10-CM Coding Skill is part of the Claude for Healthcare plugin, and the plugin's bundled ICD-10 Codes connector provides the skill's lookup tools out of the box.

The results cannot drive coverage decisions unreviewed. The plugin is experimental and is provided as-is for evaluation against test/sandbox systems. It is not validated for clinical use, it is not a medical device, and it should not drive patient-care or coverage decisions without qualified human review. His trial therefore belongs on a test or sandbox system, with a qualified person reviewing anything that touches coverage.